**Q: After our admin changed the Claude Desktop config, connector icons vanished and an MCP Apps widget shows an error. Is something broken?**

Those symptoms match `disableNonessentialServices` being turned on. This key of Claude Desktop on 3P (third-party deployments) appears in the app as "Block nonessential services". It is a boolean, default `false`, available since version 1.2581.0.

When it is `true`, the app blocks connector and site icons, hosted previews, MCP Apps widgets, spellcheck on Linux, and GitLab and Gerrit status. A blocked widget shows an error, so the message you see is the expected result of the setting. Ask your administrator whether the key is on.